Submission order and result order need not agree in a Claude API Message Batch: the third request sent may be the first one read back. A Ruby program that has to file each reply against the right record therefore needs a label that travels with the request. That label is `custom_id`. It is set on each request given to `client.messages.batches.create`, for example `custom_id: "request-1"`, and read from each result entry as `entry.custom_id`.

```ruby
by_id = {}
client.messages.batches.results_streaming(batch.id).each do |entry|
  by_id[entry.custom_id] = entry.result
end
first_request_result = by_id["request-1"]
```